**Am I right that legal-builder-hub's setup doesn't dig through my old Claude chats to work out who I am?**

You're right. The cold-start-interview skill in the `legal-builder-hub` plugin tells Claude to build a fresh practice profile from your answers only. It is not to read your personal Claude history, other conversations or the CLAUDE.md file in your home directory. The current conversation is handled with a check: if you mentioned something relevant earlier in it, such as your firm or team, Claude is instructed to ask you before folding it into the profile. The skill's rule is that "Nothing gets added to configuration unless the user types or approves it."